**Checking whether retrieval missed needed chunks**

For a language model to see everything an answer requires, a retrieval augmented generation (RAG) system has to fetch all of the relevant chunks. The Claude Cookbook's RAG guide quantifies this by asking how many of the correct chunks that exist were actually retrieved, using |Retrieved ∩ Correct| / |Correct|. When a question has two correct chunks and the retriever finds one, the score is 1/2. A low score points to important material being left behind, and a high score shows comprehensive coverage. The guide calls this completeness measure Recall.